Some parts of a regulatory-legal setup are open to change and some are not. A user may move the materiality threshold that filters the digest, though lowering it toward a level where the digest turns into noise should draw a warning from Claude. Cited regulations keep their `[verify]` tags, feed pulls keep their source attribution and gap triage keeps its `[review]` flag. These rules form the "Flag guardrail degradation" guardrail of `/regulatory-legal:customize` in Anthropic's claude-for-legal repository.